A documentation lead has been letting Claude read her team's docs project on GitHub and now wants it to make changes there too. Everything else about its access should stay put.

In the beta Claude Tag API, a Bundle keeps two lists of GitHub repositories, one for write access and one for read-only access. Update Bundle Repositories replaces them:

```
POST /v1/organizations/claude_tag/bundles/{bundle_id}/repositories
```

Moving a repository between the lists requires sending both. She posts the write list with the docs project added and the read-only list with it taken out, keeping every other entry, because each list she sends replaces the old one.

A list omitted from the request is unchanged, while null or an empty list clears it. Any entry that a list does not already hold must be available to the organization, which applies to the docs project as it joins the write list.